**Q: The error says "Azure AI Foundry," but we're on Microsoft Foundry. Surely that restriction is for some other product and I just have the header wrong?**

It's the same product. The message uses the name Azure AI Foundry for Microsoft Foundry, and your beta header isn't the cause. Server-side fallback, the beta that retries a refused Claude request on another model through the `fallbacks` field, is not available on Microsoft Foundry. A request there that sets the field gets a 400 `invalid_request_error`:

```text
The `fallbacks` parameter is not supported for Azure AI Foundry requests.
```

The feature runs in beta on the Claude API and on Claude Models on Google Cloud (Anthropic managed). For Foundry traffic, drop the field and use client-side fallback or a retry that you write.